**Four assumptions that break Rate Limits API integrations**

Anthropic's Rate Limits API exposes the Claude API limits configured for an organization and its workspaces. Each assumption below sounds reasonable and leads to wrong behavior.

**"The numbers are fixed, so I'll copy them into the config file."** Anthropic adjusts limits, and a hardcoded value drifts away from the real one when that happens. A gateway or proxy should fetch current limits as it boots and refresh them on a schedule.

**"The workspace response shows everything that applies to the workspace."** By default it contains only overrides, meaning values stored on that workspace. Values inherited from the organization stay out of the response unless the request passes `include_inherited=true`. Inherited values then arrive tagged this way:

```json
"source": {"type": "organization"}
```

**"The organization list covers every Claude product we use."** `/v1/organizations/rate_limits` covers the Messages API and its supporting resources. Its rate limit groups describe models, the Message Batches API and the web search tool, and `group_type` filters the list to a single type of group. No filter value will surface limits for Claude Managed Agents or other products, because they are not included.

**"A workspace key is enough to read that workspace's own limits."** The endpoints belong to the Admin API, and keys scoped to one workspace don't work with them. Authenticate with one of these:

- a Console Admin API key;
- an access token that has the `org:admin` scope;
- a personal or service account key scoped to the organization, which acts with the permissions of its user or service account.